**My MCP gateway sits in front of several tools. Should it forward the agent identity token from self-hosted Claude Managed Agents to each one so they can authenticate too?**

No, the gateway should never pass the token on. Have it call every tool using its own credential.

The agent identity token is a short-lived JWT that names an agent, and anyone holding it can act as that agent at its audience until it expires. Forwarding it would give that ability to each tool behind the gateway. The token's use ends at the gateway: verify it, check that an access rule allows its `agent_id` claim, and then make the call to, say, the ticket tool with the gateway's credential.